**Jumping to a conversation that Claude located**

A user may want to open an earlier chat or task directly once Claude has turned it up by searching the device's other sessions. In Claude Desktop on third-party (3P), the way to get there is to ask Claude for a link and click it, which brings up the session in the app. Versions 20.10192.0 and later support these links to chats and tasks that the search found.